The on-call Bundle and the Bundles that Claude Tag manages for itself differ in visibility. The Claude Tag API (beta, Claude Enterprise only) lists and reads the on-call Bundle, the one claude.ai attaches in an on-call setup, although it can't change that Bundle's contents. Self-managed Bundles never appear in a list. A channel's own Bundle, which Claude Tag creates for a channel, belongs to that second group, and people change it in claude.ai.